**Q: Both "cloud provider" and "has an account team" describe us. Do we just pick whichever route to zero retention on Claude Opus 5.6 looks easier?**

You don't choose. For Claude Opus 5.6 under Legacy ZDR (legacy zero data retention), go down this list and follow the first case that describes your organization:

1. You run a platform that offers Claude to your own customers.
2. You use Claude through a cloud provider.
3. You have an Anthropic account team.
4. You have no account team.

Your case is the second, unless you also run such a platform. Cases 1 to 3 ask the account team about eligibility. Case 4 applies in the Verification Portal unless the organization already qualifies for Enterprise Frontier Safeguards (EFS). The list doesn't cover EFS requests or App Attest apps.